**Already have an HTML email with signed-off wording. Can Email Template Design – Automations.app change it without starting over?**

It has a skill for that job, `edit-reusable-email-template`. The plugin's Claude marketplace listing describes it as revising an existing HTML email template or an owned mockup, so the starting point can be working HTML or a design mockup that you own. While revising, the skill preserves four things: approved copy, links, brand and reusable blocks. Your signed-off wording is the approved copy in that list. Reusable blocks are the parts of a template meant to be used again in other emails.